Two former classmates compare needs over lunch. One watches a few portfolio companies closely, while the other trades on shifts across whole industries. Both want staffing updates delivered regularly instead of assembling them by hand.

The Reports feature of Aura Intelligence, a workforce analytics platform that uses Claude in Amazon Bedrock, is meant for both. With Reports, a client creates a personalized data set and receives it on a personalized schedule. In Anthropic's case study, Aura technical leader Setareh Lotfi said: "Private equity funds have a very different use case than a hedge fund. Whether you're a private equity fund closely monitoring a small set of companies, or a hedge fund looking for macro industry trends, our new Reports feature will keep you updated."